Inferred file kinds, path references from one file to another, and a `claude-lock.json` file are three traits of the way Claude Platform resources are kept as version-controlled files. The command behind them can be set up in CI, and it accepts `--upgrade`, `--prune`, `--lock-file`, `--force`, `--yes` and `--dry-run`. That command is `ant apply` in the Anthropic CLI (`ant`), shown here with one of its flags:

```
ant apply --dry-run
```